**Q: How does the model even know a skill exists before it uses it? And what does that awareness cost in tokens?**

It learns about skills from the catalog, which is tier 1 of the three-tier loading strategy that Agent Skills calls progressive disclosure. At session start, the agent loads just two pieces of information for each available skill: its name and its description. That costs roughly 50-100 tokens per skill.

Because the catalog is present from the beginning of the session, the model knows which skills are available. The heavier material is not part of this tier. A skill's full `SKILL.md` body (tier 2) is loaded only when the skill is activated, and its scripts, references and assets (tier 3) only when the instructions reference them.